A reviewer at a scuba charter marketplace sends back a design document with two comments: "Which container does the initial setup?" and "What key type does the generated authority use?" The developer, who is connecting Claude to the boat-availability tools, had written "TBD" for both.

For MCP tunnels in Claude Enterprise, release 3.0.0 (December 15, 2026) settled each point. The setup component ran from the proxy image, `tunnel-gateway` `v1.0.0`. The release's other image was the tunnel client, `tunnel-client` `v0.4.9`, and no third image was listed for setup.

A certificate authority (CA) created by the setup component used ECDSA P-384. The document should word that entry narrowly, since the statement covers a CA that the setup component itself created. Naming release 3.0.0 beside both answers keeps them tied to the right version.